A site reliability engineer wants each agent session on her infrastructure limited by a written list of the files and network destinations it may touch. She would also prefer a command-line setup to SDK code.

The `openshell/` demo for Claude Managed Agents fits. It is in `managed-agents/self-hosted-sandboxes` of Anthropic's `claude-quickstarts` repository and runs each session in its own NVIDIA OpenShell sandbox. A file named `policy.yaml` governs the sandbox with a filesystem allowlist and one network rule, which covers six routes on `api.anthropic.com`.

Both sides use the `ant` CLI, with no SDK worker. The host runs the poller, `ant beta:worker poll`. Inside the sandbox, `ant beta:worker run` reads a per-session token from stdin through the `--work-secret-file` option. As a result the environment key, the credential the host polls with, never enters a sandbox.